**Tests just finished and I want to lift plan mode before Claude responds. Does my instruction go before or after the results?**

After. On a Claude model that accepts mid-conversation system messages, the operator instruction is a `role: "system"` message following the user message with the tool results:

```json
[
  {
    "role": "assistant",
    "content": [
      { "type": "thinking", "thinking": "", "signature": "..." },
      {
        "type": "tool_use",
        "id": "toolu_01",
        "name": "run_tests",
        "input": { "path": "tests/" }
      }
    ]
  },
  {
    "role": "user",
    "content": [
      { "type": "tool_result", "tool_use_id": "toolu_01", "content": "2 failed, 48 passed" }
    ]
  },
  {
    "role": "system",
    "content": "Plan mode is off. You can edit files."
  }
]
```

Breaking the placement rules for system messages gets a 400 error. Leave the message in place afterward: on models with preserved thinking, such as Claude Opus 5.6, deleting or rewording it invalidates later thinking.